**Q: I exported our settings from Claude Desktop's in-app configuration window on a Mac, and the file has both `taskSessionRetentionDays` and `coworkSessionRetentionDays`. Is that a bug? Which one counts?**

It isn't a bug. These are the newer and earlier names of one setting, one of six Claude Desktop on 3P keys renamed in version 19.28495.0. A macOS or Windows export from the in-app configuration window can hold such a setting under both names.

When a single configuration source contains both, Claude Desktop uses the newer name's value, here `taskSessionRetentionDays`, unless that value is blank. Editing only the `coworkSessionRetentionDays` line would therefore be overridden by a non-blank newer value. If you edit the exported file, change both entries so that their values stay the same.